The JSON Schema vocabulary supported by Claude API structured outputs, which hold responses and strict tool inputs to a schema, starts with seven basic types: object, array, string, integer, number, boolean and null. The keywords `enum`, `const`, `anyOf`, `allOf` and `$ref`/`$defs` are supported as well. This schema uses three of the types and `enum`:

```json
{
  "type": "object",
  "properties": {
    "unit": {"type": "string", "enum": ["celsius", "fahrenheit"]},
    "reading": {"type": "number"}
  },
  "required": ["unit", "reading"],
  "additionalProperties": false
}
```

Every object needs `additionalProperties: false`, and recursive schemas are not supported.